`GET https://api.zoom.us/v2/report/meetings/{meetingId}/participants` returns the participant report for a Zoom meeting. The `meetingId` segment accepts either the meeting ID or the meeting UUID. A UUID that contains `/` or `//` must be double-encoded before it goes into the URL. The usage-reporting guide in the partner-built Zoom plugin for Claude handles this at the start of `getMeetingParticipants` by applying `encodeURIComponent` twice:

```javascript
const encodedId = meetingId.includes('/') 
  ? encodeURIComponent(encodeURIComponent(meetingId))
  : meetingId;
```